Security leaders who need a way to think about governing AI agents are the audience for a session that Anthropic describes as a working framework, one that reaches past any individual product. Jason Clinton, who holds the Deputy CISO role at Anthropic, is the speaker. Anthropic offers it as an on-demand webinar under the title "Secure the Advantage: A CISO's Guide to Agentic AI".